**Q: Green, yellow, red cells in the close packet's Reconciliation sheet. What maps to what?**

A: Those fills color-code the Status column. In the close packet built by the month-end-prep skill in Anthropic's small-business plugin, the Reconciliation sheet compares ledger deposits with payment processor settlements, and Status takes one of five values spread over three colors:

- Green fill: RECONCILED
- Yellow fill: DATE_MISMATCH or UNRECONCILED_IN_LEDGER
- Red fill: MISSING_IN_LEDGER or UNMATCHED_DEPOSIT

Green is reserved for a single status, while yellow and red each cover two. To tell which of the two applies to a yellow or red row, read the status text in the cell.